Export headers for Claude for M365 telemetry are delivered to the browser of every signed-in user, so a backend credential placed in them travels there too. It can stay out of the headers if a component under your control authenticates to the backend and forwards the data. That component is a self-run OpenTelemetry Collector: set it as the add-in's collector endpoint and configure the `cors` block of its OTLP HTTP receiver so that browser exports are accepted.